**Where a Zoom Contact Center integration can run**

Three places can host a Zoom Contact Center integration: inside the Zoom client, on an external website, or in a native mobile app. Inside the client, it takes the form of a Zoom Contact Center App, an embedded webview. External sites use the Web SDK/Campaign SDK, and mobile apps use the Android/iOS native SDK. The partner-built Zoom plugin for Claude groups these three choices into the layer of its Contact Center architecture called the Integration Surface.